# Troubleshooting: Code sessions behave differently after Claude Desktop v5.11492.5

Claude Desktop v5.11492.5, released 2026-11-13, bundled Claude Code 2.1.325. The two releases just before it, v5.11492.2 (also 2026-11-13) and v5.11492.0 (2026-11-12), carried Claude Code 2.1.321. The symptoms below appear in Code sessions after the move to v5.11492.5.

**Shell commands stop for approval on macOS or Linux.** The release changed commands that run in the sandbox. Most of them ask first in the Manual and Accept edits permission modes, and Auto mode checks many of them. A routine can also halt at a prompt. To reverse the change, put this in `~/.claude/settings.json`, creating it if needed:

```json
{
  "sandbox": {
    "autoAllowBashIfSandboxed": true
  }
}
```

**A command that an allow rule used to cover now asks.** Check whether the rule names a variable. Some such rules, `Bash(NODE_ENV*)` for example, stopped matching in this release, so their commands need approval.

**A Git worktree command fails.** Sandboxed `git worktree add`, `git worktree move` and `git worktree remove` were changed to fail. A commit fails too when it is made in a worktree that the session was neither started in nor given.

**A workflow has paused.** In local sessions, workflows were changed to pause at the usage limit of your Claude plan. They continue after the limit resets under two conditions: the reset is within a day, and "Auto-continue when limits reset" is on.